**Troubleshooting: a Claude Code routine will not fire (400, 401, 403, 404)**

This entry covers rejected calls to `POST https://api.anthropic.com/v1/claude_code/routines/{routine_id}/fire`, the experimental endpoint that starts a run of a Claude Code routine, a saved prompt with repositories and connectors.

Begin with the response body. Failures come in the standard Anthropic error envelope, and `error.type` names the kind of problem:

```json
{"type": "error", "error": {"type": "not_found_error", "message": "<string>"}}
```

**400 `invalid_request_error`.** Three causes are possible. The `anthropic-version` header is absent or holds an unsupported value, the `text` field runs past 65,536 characters, or the routine is paused. If a request that worked yesterday fails unchanged today, check whether someone paused the routine.

**401 `authentication_error`.** Either the `Authorization` header carries no bearer token, or the token does not match the routine in the URL. One way to get a stale token is regeneration: generating a new token revokes the one before it, so a caller still holding the old value has lost access. Tokens are created and revoked in the routine's API trigger settings at claude.ai/code/routines, and no public API manages them, so the replacement has to come from the web UI.

**403 `permission_error`.** The account or organization lacks access to this endpoint. Calling it requires a claude.ai account on a Pro, Max, Ultra, Team, or Enterprise plan with Claude Code on the web enabled.

**404 `not_found_error`.** The routine does not exist. Compare the `routine_id` in the URL with the one shown when the API trigger was added; the value starts with `trig_`, not `routine_`.